Which workspace does the Claude API access token on your computer belong to? The one you selected in the browser during your first CLI sign-in. If you are a member of several organizations, an organization choice came just before the workspace choice. The command that opens the browser and leads to the token being saved locally is `ant auth login`, from the `ant` CLI.